**How to add file checks to an existing Inference hooks setup**

An organization that already sends prompt checks to its AI security server can add file checks, which submit files uploaded on claude.ai to the same server for an allow or deny verdict.

**Confirm eligibility.** File checks are a beta for Claude Enterprise organizations, and not all of them qualify. An organization on a HIPAA-ready Enterprise plan, for example, can't use them.

**Reuse the connection.** The endpoint, the signing secret and the **Failure handling** setting are shared with prompt checks. Review **Failure handling** in particular, because it decides the outcome when your server gives no answer to a file check. Shadow mode, the rollout percentage and **Limit by role** govern file checks as well.

**Turn on enforcement.** The blocking flow runs when **Check files** and **Enforce verdicts** are on, shadow mode doesn't apply, and the upload is within the rollout percentage. For a covered upload, Anthropic then tests the size limit, reads the sensitivity labels, and sends your server the request, known as a file frame. Set **File verdict timeout (ms)** to the time your server has to reply, keeping in mind that the upload waits for the verdict.

**Leave prompt checks running.** Keep **Check prompts and tool calls** on. When the Claude app reads a file itself and sends the text with the message, a prompt check is the only check that can see it. If the text is long, even that check might see just a portion, or none.

**Tell your members.** They should know that a file's details reach your server as soon as they attach it, before they send anything.